A travel agency holds the Amazon S3 bucket behind a Claude-based itinerary planner. Its operations engineer sees one Anthropic role being assumed for what seem to be different jobs, and tries to tell them apart by time of day.

With an Enterprise Frontier Safeguards (EFS) customer-held bucket, the job is already on record. When Anthropic assumes the review role, `anthropic-efs-${RoleDigest}-review`, it names the session's job in the STS source identity, a label set on the session. AWS CloudTrail records that source identity.

The role's trust policy accepts three values:

```yaml
sts:SourceIdentity: [anthropic-efs-review-cases, anthropic-efs-review-responses, anthropic-efs-review-removal]
```

The engineer can read the source identity in CloudTrail and stop inferring from timestamps. A session labelled `anthropic-efs-review-removal` is the only kind on this role that can delete, while one labelled `anthropic-efs-review-cases` or `anthropic-efs-review-responses` holds the role's other grants.